`bedrock-mantle` is both the host prefix and the SigV4 signing name for counting Claude tokens on Amazon Bedrock. The request is a POST to the path `/anthropic/v1/messages/count_tokens` with the header `anthropic-version: 2026-10-21`. In curl, authentication uses `--aws-sigv4`, a `--user` pair of AWS access key ID and secret access key, and an `x-amz-security-token` header for the session token:

```bash
curl https://bedrock-mantle.$AWS_REGION.api.aws/anthropic/v1/messages/count_tokens \
    -H 'Content-Type: application/json' \
    -H 'anthropic-version: 2026-10-21' \
    --aws-sigv4 "aws:amz:$AWS_REGION:bedrock-mantle" \
    --user "$AWS_ACCESS_KEY_ID:$AWS_SECRET_ACCESS_KEY" \
    -H "x-amz-security-token: $AWS_SESSION_TOKEN" \
    -d '{"messages": [{"content": "Hello, world", "role": "user"}], "model": "anthropic.claude-opus-5-5"}'
```